Two Claude models can share base prices and still bill differently for prompt caching reads. Claude Sonnet 5 and Claude Sonnet 5.6 both cost $2 for input and $10 for output per million tokens, yet a cache read is 10% of the base input price on Claude Sonnet 5 and 5% on Claude Sonnet 5.6. Comparing models on cost therefore calls for the complete price list, with caching rates and batch discounts alongside the base figures. Claude Platform keeps that list on its Pricing page, https://platform.claude.com/docs/en/about-claude/pricing.